**Q: If two investment firms buy Claude access for the same number of staff, shouldn't they get about the same value out of it?**

Not according to Anthropic's guide "The AI Investment Firm". It says that two investment firms can equip the same number of people with access to Claude and still see different results. What an individual analyst gets from Claude depends on what the firm has built around it, and the guide names three things. The first is which systems Claude can read from and write to. The second is how much of the work Claude is trusted to finish. The third is whether the team's best methods are written down in a place where everyone can run them. Two firms with equal headcount on Claude can differ on any of these three.